`ResourceLink` and `EmbeddedResource` can both appear in a prompt or tool call result in the Model Context Protocol (MCP) schema version 2026-07-28, but they carry different things. `EmbeddedResource` (`type: "resource"`) includes the resource's actual contents in its `resource` field. `ResourceLink` (`type: "resource_link"`) has no contents field; it identifies the resource by URI and describes it with metadata such as `name` and `mimeType`.

```json
{ "type": "resource_link", "uri": "file:///example.txt", "name": "example.txt" }
```

```json
{
  "type": "resource",
  "resource": { "uri": "file:///example.txt", "mimeType": "text/plain", "text": "Resource content" }
}
```